**How skill-creator records what helped or hurt a skill**

A vague instruction and a missing validation script are the two shortcomings shown in the sample `analysis.json` for the skill-creator plugin (anthropics/claude-plugins-official). Clear step-by-step instructions and an included validation script are the two merits credited to the winning skill. The post-hoc analyzer, which produces this file, records such observations as plain strings, for example:

```json
"Included validation script that caught formatting errors"
```

```json
"No script for validation, agent had to improvise"
```

Strings about the winning skill belong in the list `winner_strengths`, and strings about the losing skill belong in `loser_weaknesses`.